# Briefing: Four Zoom Scopes That Cannot Be Guessed from the Endpoint Name

Many of Zoom's granular OAuth scopes read as product, action and resource separated by colons, so a scope often resembles its endpoint's name. The `granular-scopes.md` file in the Zoom plugin for Claude, part of Anthropic's knowledge-work-plugins repository, lists several Zoom Rooms and Zoom Scheduler cases where a guess would come out wrong.

**Deleting a Zoom Rooms location is a write.** "Delete a location" is listed under `zoom_rooms:write:location:admin` and `zoom_rooms:write:location:master`, exactly the scopes given for "Add a location". The reference shows no delete scope for that endpoint.

**Assigning a tag is an update on `room_tag`.** Both "Assign Tags to a Zoom Room" and "Assign Tags to Zoom Rooms By Location ID" map to `zoom_rooms:update:room_tag:admin`. The reverse operation, "Un-assign Tags from a Zoom Room", maps to `zoom_rooms:delete:room_tag:admin`.

**Scheduler's schedule scopes name the operation twice.** The resource part includes the operation again after the action:

- List schedules: `scheduler:read:list_schedule`
- Get schedules: `scheduler:read:get_schedule`
- Insert schedules: `scheduler:write:insert_schedule`
- Patch schedules: `scheduler:update:patch_schedule`
- Delete schedules: `scheduler:delete:delete_schedule`

All five also exist with `:admin` appended. The list scope uses the singular `list_schedule`, although the endpoint is called "List schedules".

**"List team" borrows a schedule scope.** This Zoom Scheduler endpoint has no team-specific scope in the reference. It is listed with `scheduler:read:get_schedule` and `scheduler:read:get_schedule:admin`, the pair that "Get schedules" uses.